# Four ledgers compared in the month-end-prep skill

The month-end-prep skill, part of Anthropic's small-business plugin, reconciles a company's accounting ledger and produces a close packet. It needs a profit and loss report (P&L) and a register, meaning the transactions or documents for the month. Some ledgers also have an attention signal, the marker that shows which items still need work. NetSuite, Xero, MYOB and Zoho Books differ in what they can supply.

| Ledger | What it supplies | What comes from elsewhere |
|---|---|---|
| NetSuite | P&L and register, through reports and SuiteQL | No gap is named |
| Xero | A register of bills, invoices and the bank queue | No gap is named |
| MYOB | P&L and accounts receivable and payable (AR/AP) balances | The bank side, from a statement |
| Zoho Books | A document register and bank balances | The P&L and the payout match, from exports |

NetSuite is treated as a ledger of record, and the skill describes it as common at the larger end of the small-business segment.

Xero is also a ledger of record. Its attention signal is unreconciled bank lines, and `reference/xero-reconcile.md` holds the mapping.

MYOB's limit is on the bank side. It provides no bank balances, which is why a bank statement is needed to finish the close.

Zoho Books, another ledger of record, has a register made of invoices, expenses and purchase orders. The uncategorised count that accompanies its bank balances serves as the attention signal. Exports are needed because there are no report or bank-feed endpoints. Its mapping is kept in `reference/zoho-books-reconcile.md`.